The storage layer of a capture-the-flag training platform normalizes chats before saving them: empty entries are deleted and older turns are rewritten. Its hint bot is moving to Claude Mythos 5.2, a model limited to organizations verified through Anthropic's verification programs, and long exercises rely on the bot's earlier reasoning.

That reasoning is carried in `thinking` blocks. Each one should be passed back unchanged on every turn, including the empty ones. History should be append-only, with new turns added at the end and earlier ones untouched, which also keeps the prompt cache warm.

Because this code assembles the `messages` array itself, it should be tested for edited turns against `claude-mythos-5-2`, and every `prefix_binding_mismatch` entry that the test reports should be fixed. On Claude Mythos 5.2, a request that fails this prefix check gets a 400 error. On Amazon Bedrock, that error is a breaking change from Claude Mythos 5.1.